**Two hundred worked examples sit in our support team's shared drive. Would packing all of them into one Agent Skill slow Claude down or crowd its context?**

They won't crowd the context window. An Agent Skill is a directory of instructions, scripts and reference files on a virtual machine, and a bundled file consumes no tokens until Claude accesses it. Examples that a task never opens stay on the filesystem with no context penalty.

That is why there is no practical limit on bundled content: a Skill can carry extensive examples, comprehensive API documentation or large datasets. The cost arrives only on use. When Claude reads a reference file, that file's contents load into context, so you pay for the examples Claude opens and nothing for the rest.